The `k12-lesson-differentiation` skill (anthropics/k12-teacher-skills) includes a check before handover. Claude reads the Claude Docs and the artboards, which are the individual printed pages, back and compares them with `differentiation.json`, the file that holds the lesson's content. Each worksheet should set the tasks the plan says it does: the same number of tasks, with the same numbers and level of thinking, and only the scaffolding and extension differing between groups. The exit ticket should read the same everywhere it appears. Claude fixes any mismatch.